**Someone on my team said the Unity version of Zoom's Video SDK lags well behind the native ones. Is that right?**

Yes, going by the Unity versioning and compatibility reference in the `video-sdk` skill of the partner-built Zoom plugin, found in the anthropics/knowledge-work-plugins repository. Under the heading "Contradictions or drift to watch", it says the Unity wrapper release, `0.0.2-beta`, is substantially behind the native 2.5.0 package family. The wrapper is the package that brings the Zoom Video SDK into Unity, and the reference records it as `unity-zoom-video-sdk-0.0.2-beta.zip`. The same reference advises treating the wrapper as a potentially partial feature surface versus the native SDKs.